The tile endpoints of the Access Transparency transparency log (beta) share one set of addressing errors. They are `GET /v1/compliance/transparency_log/tile/{level}/{index}` for hash tiles and `GET /v1/compliance/transparency_log/tile/entries/{index}` for entry bundles, both in the Compliance API. A malformed `level`, `index` or partial-tile width returns `400`. A tile position beyond the current tree size returns `404`. A `404` can also answer a request for the partial form of a tile that has since filled.